Opening an app in order to perform financial tasks may at some point disappear, in the belief of Qonto, a banking and bookkeeping provider whose in-app AI agents use Claude for their most complex work. The medium-term ambition changes who starts the conversation. "We start to pull the user when their attention is required, when there is an alert, versus having the user go into the app to perform tasks," said Sophie Cornay of Qonto's AI Lab in Anthropic's customer story on the company. She called this next step moving to proactivity.